**Where are the files Claude created?**

*I'm new to the Claude API. I asked Claude to write a file using code execution, from Go. How do I find out what it produced?*

Generated files are listed on the result block, one id each. With the Anthropic Go SDK, iterate `b.Content.Content` and read `output.FileID`. The same loop works on both result types, `BashCodeExecutionToolResultBlock` and `CodeExecutionToolResultBlock`, so collect from both:

```go
var fileIDs []string
for _, block := range response.Content {
    switch b := block.AsAny().(type) {
    case anthropic.BashCodeExecutionToolResultBlock:
        if b.Content.Type == "bash_code_execution_result" {
            for _, output := range b.Content.Content {
                fileIDs = append(fileIDs, output.FileID)
            }
        }
    case anthropic.CodeExecutionToolResultBlock:
        for _, output := range b.Content.Content {
            fileIDs = append(fileIDs, output.FileID)
        }
    }
}
```

Pass each collected id to `client.Files.Download` to fetch the contents.